`windows/Set-ClaudeCodePolicy.ps1` is a PowerShell template among the Claude Code MDM (mobile device management) deployment examples in `examples/mdm` of the anthropics/claude-code repository. It is meant for Intune's **Platform scripts** feature. The script writes the file `managed-settings.json` to this directory:

```
C:\Program Files\ClaudeCode\
```

As with the other examples there, it is a community-maintained starting point that may be unsupported or incorrect, and the deployer is responsible for the resulting configuration.